"Professional AI Tool" is a term defined in the Usage Terms of the CoCounsel Legal connector, the Thomson Reuters connector listed in the Claude marketplace. It means "a third-party application or service whose primary purpose is to perform legal, audit, tax, compliance, or accounting research, analysis, drafting, summarization, automation, or similar tasks using artificial intelligence." Users of the connector must not make Thomson Reuters content available to another tool of this kind.